**True or false: four claims about thinking in Claude tool loops**

In these claims, *thinking* is the reasoning Claude does before it responds, and a *turn* is the whole tool loop, from the user's input to Claude's full response, however many API requests that takes.

**"Some Claude models discard a turn's earlier thinking after each tool call."**
False. Thinking from previous requests of the current turn remains in the context on all models. The statement concerns the turn in progress; blocks from other turns have their own rules. Client code also has a part to play: when it returns a tool result, it sends the assistant message whole, with every `thinking` and `redacted_thinking` block in the original order. Editing, reordering or dropping some blocks of a run produces a 400 error.

**"A low `max_tokens` keeps the entire loop small."**
False. The limit is enforced request by request, so a turn made of many requests is not capped by it. A developer who wants Claude to work toward a target for the complete turn uses a task budget.

**"One `thinking` value behaves identically on every model."**
False. The `thinking` field configures the feature, and what a value does varies by model. An agent moved to a different model needs its setting checked again. The setting should also stay fixed until the turn finishes, because a change between a tool call and its result causes that request to be served with thinking off, without an error.

**"An application can show something before the answer arrives."**
True. It can stream a summary of Claude's thinking, display that summary as it comes in, and then display the answer. The display code should allow for responses with no thinking block, since Claude determines the need again for each request.